A freelance reporter in Milan is preparing a story that compares public information released by Italy, the United States and Canada. She knows that each government keeps an open data site, and she would like to explore those sites from Claude. The Claude marketplace lists a plugin for this purpose, CKAN MCP Server, at claude.com/marketplace/plugins/ckan-mcp-server. Its listing describes it as a way to explore open data portals based on CKAN and gives three examples: dati.gov.it, data.gov and open.canada.ca. Those match the three countries in her story. The examples end with an ellipsis, so they are not a complete list of the portals that CKAN MCP Server covers. To get it, she opens the listing page and uses its "Add to Claude" button, which opens in a new tab.